**Setting up GitHub for Claude Tag, and our org's row says "Needs permissions." I'm a Claude admin but just a regular member on GitHub. Can I clear this myself?**

Not without help. On `claude.ai/admin-settings/source-control`, **Needs permissions** means the GitHub App install is waiting on a GitHub organization owner. An owner clicks **Review permissions** and approves the install on github.com.

Since you aren't an owner, use the link on that page labeled **Not the GitHub owner? Send instructions**. A dialog opens; click **Copy message** to copy a request, then send it to someone who is a GitHub organization owner. The status you want to see for the organization in the **GitHub** section is **Connected**.